**Worked Example: Two Kinds of Question for Ask Aya**

Ask Aya is the AI support tool that the National Domestic Workers Alliance (NDWA) built on Claude. It launched in March 2026. Anthropic's case study, which files NDWA under Beneficial Deployments as a small North American user of Claude for Nonprofits, shows how the tool treats everyday and high-stakes questions differently.

**Case 1: an everyday request.** A worker whose first language is Spanish wants to write a message to an employer in English. This is one of the concrete asks that workers bring to Ask Aya, along with requesting time off for a daughter's birthday and drafting a raise request. The worker can ask at any hour, in Spanish or English. Behind the scenes, the complexity of the question determines how Ask Aya routes it among Claude Opus, Sonnet, and Haiku. Evaluations and monitoring are routed the same way, which manages cost and keeps the architecture model-agnostic. NDWA assessed candidate providers continuously for qualities that such an exchange depends on: accuracy, cultural fluency in both languages, and a tone like that of its own organizers.

**Case 2: a high-stakes question.** A worker raises a sensitive immigration question, or one whose answer would amount to the unauthorized practice of law. Guardrails built by the NDWA team keep Ask Aya from straying into either area. The built-in handoff to a trusted human expert applies instead, and the worker is referred to an attorney, a local affiliate, or NDWA's fully staffed worker experience team. Behavior in these moments is the hardest evaluation work, according to the case study.

**Scale.** About 2,200 people used Ask Aya when the case study appeared, with a larger rollout planned. NDWA aims to reach 10% of the 2.2 million domestic workers.